Looking at the logs of a cooking school's handout editor, its developer sees a check fail, followed by a finished Word file assembled anyway. Her instructions list the check and the reassembly one after the other, with nothing tying the second to the result of the first.

An explicit gate closes that gap. In an Agent Skill, the instructions that Claude reads from `SKILL.md`, the rebuild step can be made conditional on validation. Anthropic's example document editing Skill validates the edited XML with `python ooxml/scripts/validate.py unpacked_dir/`, repeats fixes until it passes, and ends like this:

```markdown
4. **Only proceed when validation passes**
5. Rebuild: `python ooxml/scripts/pack.py unpacked_dir/ output.docx`
6. Test the output document
```

The bolded line stands between validation and `pack.py`, so `output.docx` is meant to be built only from XML that passed. The process does not stop at the rebuild, since step 6 tests the resulting document.